**Pre-launch checklist for a Claude API agent with code execution and side-effecting tools**

Work through these items before shipping an agent that mixes server-side code execution with tools of your own.

1. **List every tool with side effects.** Sending email, modifying a database and making a financial transaction all qualify. The SDK tool runner (beta), which drives the tool loop for you, executes your functions automatically whenever Claude requests them. Validate the inputs of each such tool.

2. **Put a person in front of destructive operations.** Gate them behind human approval. The manual agentic loop, where your code sends each request and runs each tool, is the recommended place for that gate.

3. **Bound the resumes.** `stop_reason: "pause_turn"` appears when the server-side sampling loop reaches its iteration limit. If your manual loop already appends the paused response and sends the request again, you can skip a separate resume block. Confirm that the loop still stops after a fixed number of resumes, since the cap guards against an infinite loop.

4. **Never clear the container ID.** Code execution responses carry a `container`, and its `id` goes back as the `container` parameter on every later request. Some later responses have no `container` field. Check that your code updates the stored ID only when a response supplies one, and otherwise keeps sending the last ID it received.

5. **Use the object form with Skills.** When the reused container is combined with Skills, the parameter is an object that holds both the ID and the skills list:

```python
container={"id": <id>, "skills": [...]}
```

6. **Test with a long job.** Write a file before a pause and verify that it still exists after the resume.